A Business or Enterprise plan is what a Granola user needs before Claude can work with meeting transcripts or the full history of meetings. This requirement appears in the Claude Marketplace listing for the Granola plugin. The plugin's stated job is to give Claude the meeting context that a user keeps in Granola, an AI notepad for meetings, and the listing names notes, AI summaries and full transcripts as the parts of that context.